When a Claude Enterprise MCP tunnel is no longer needed, the matching task is to remove it. When it needs a new route or a different setting, you deploy that by applying a change. One further case is specific to Helm: if the install has to operate at the tunnel client limit, the thing to alter is the rollout strategy.